**Q: In the "Agents that remember" workshop, Dreaming is just the name for adding persistent memory to the agent, correct?**

No, the description of this Code with Claude workshop lists them as two separate steps. Participants first wire persistent memory onto a Claude agent. After that, they "use Dreaming to batch-consolidate past transcripts into structured recall." By that account, Dreaming takes an agent's earlier transcripts as its input, consolidates them in a batch, and yields structured recall as the result. The two steps together serve the stated goal of the 45-minute workshop, which is an agent that remembers across sessions instead of losing what it learned each time a session is closed.